**Where do scheduled sessions get their repo, vault and cap?**

With scheduled runs, the developer writes no CreateSession request for each firing, so session settings go on the deployment. In the Claude Managed Agents beta, a GitHub repository still goes in `resources`, vault credentials still go in `vault_ids`, and a spending cap still goes in `budget`, all in the shapes used for sessions. Each fired session receives a copy of the deployment's `budget`. The request that carries these optional fields is CreateDeployment.